**Forum thread: "Can I add a `reason` field to the text editor tool's input?"**

*Question.* I'm building a coding assistant on the Claude API and want each file edit to carry a short justification. Where do I put the extra property in the text editor tool's input schema?

*Accepted answer.* There is nowhere to put it. The text editor tool, which lets Claude view and modify text files, is schema-less from the developer's side. Its input schema is built into Claude's model and can't be modified. That differs from other tools, where you write the input schema yourself.

For Claude 4 and later models, a type and a name are all the definition needs:

```json
{"type": "text_editor_20250728", "name": "str_replace_based_edit_tool"}
```

You also don't register separate tools for reading and writing. Every operation comes back in a `tool_use` block, which is Claude's request to run a tool, under the single name `str_replace_based_edit_tool`. Inside that block's `input`, the `command` field holds one of `view`, `str_replace`, `create` or `insert`, and the `path` field identifies the target.

*Follow-up from the asker.* So what part do I control?

*Reply.* The code that touches the files is yours. You write helper functions that read, write and modify files, and you can consider adding backup functionality to them so that mistakes are recoverable. You also write the function that looks at the command type in each of Claude's tool calls and processes it. Custom behavior around an edit can live in that code, while the shape of the request stays fixed.